# Troubleshooting permission relay in a Claude Code channel

Permission relay forwards Claude Code's tool-approval prompts through a two-way channel (an MCP server, in research preview) to a remote device. The symptoms below are often expected behavior.

**A project trust or MCP server consent dialog never reached my phone.**
Those dialogs don't relay. They show up only in the local terminal. Relay handles tool-use approvals like `Bash`, `Write`, and `Edit`.

**I replied remotely, but my answer was ignored.**
Check whether someone answered at the terminal. The local dialog stays open during relay, and if it is answered before the remote verdict arrives, Claude Code applies the terminal's answer and drops the pending remote request.

**The prompt says only `Run shell command`.**
The `description` field is a summary and never contains the command itself. When the model gives no description for a Bash call, the field falls back to that constant. Have the channel server render `input_preview`, which holds the tool's arguments, whenever there is room.

**The argument preview stops short and ends in an ellipsis.**
The client is probably older than Claude Code v2.1.211. Those versions cut `input_preview` to 200 UTF-16 units and add a trailing ellipsis, and they pass `description` through raw, without sanitizing it.

**One argument shows `(value unserializable)`.**
Claude Code v2.1.234 or later substitutes this marker for an `input_preview` field value that it can't serialize safely, for instance a circular structure or an extremely large array. The field's key still arrives at the channel server, and the remaining fields of the preview are unchanged.